Retrieval Augmented Generation (RAG) has a pitfall that comes from its own design. A RAG application on the Claude API splits documents into chunks and puts only the most relevant chunks in the prompt, leaving the rest of the text out. The included chunks might not contain all the context that Claude needs to answer the user's question.